To stamp a registry record with the time it was retrieved, a sub-agent runs `date -u +%Y-%m-%dT%H:%M:%SZ` immediately after fetching and stores the output as `fetched_at`. The record is either written in the `trial_record` shape from `reference/schemas.json`, or the fetched API v2 study object is kept unchanged as the `"trial"` value for the tools to convert. In the Clinical Trial Forecast skill from anthropics/life-sciences, the resulting file is `raw/ctgov/<NCT>.json`.